A day-long interview-prep coach condenses the older parts of a session so that practice can continue. Since switching to Claude Opus 5.6, the condensed recap sometimes ends mid-sentence or doesn't appear at all. The developer had capped output tightly because coaching replies are brief.

The recap comes from compaction, a beta feature that writes a summary of the conversation. Claude Opus 5.6 writes long compaction summaries, and a low `max_tokens` can leave one cut off or missing. On any request that can compact, the limit should be at least 16,000. At `xhigh` or `max` effort, it should be at least 64,000:

```json
{
  "model": "claude-opus-5-6",
  "max_tokens": 64000,
  "output_config": { "effort": "xhigh" },
  "messages": [{ "role": "user", "content": "..." }]
}
```

The Java and PHP SDKs name the limit `maxTokens`; C# and Go use `MaxTokens`.